**Code review: frontmatter for a PDF Agent Skill**

An Agent Skill's metadata is YAML frontmatter: `name` and `description` fields placed between two `---` lines. A developer submitted this draft for a custom Skill:

```yaml
---
name: pdf-processing
description: Extract text and tables from PDF files, fill forms, merge documents.
---
```

**Comment 1: the description does half its job.** Claude decides whether to trigger a Skill by matching the incoming request against the `description`. For that reason the field has to state two things: what the Skill does, and when to use it. The draft covers only the first. Suggested revision:

```yaml
---
name: pdf-processing
description: Extract text and tables from PDF files, fill forms, merge documents. Use when working with PDF files or when the user mentions PDFs, forms, or document extraction.
---
```

The added sentence names the situations that should trigger the Skill.

**Comment 2: on the author's worry about installing many Skills.** The author asked whether adding this Skill alongside many others would crowd the context. The frontmatter is Level 1 content, which Claude always loads at startup and places in the system prompt. Until the Skill is triggered, its name and description are the only parts occupying context, so many Skills can be installed without a context penalty.

**Comment 3: why the rest stays out.** Skills rely on progressive disclosure, meaning Claude loads information in stages as needed instead of consuming context upfront. A Skill can hold three types of content, and each loads at a different time. Metadata is the type that is always loaded.